Versions 1.55.0, 1.57.0 and 1.59.0 of the Anthropic Go SDK each extended Claude Managed Agents. Release 1.55.0 (2026-06-30) added event delta streaming, agent overrides, reverse pagination, vault credential injection scoping, and webhook events for agents and deployments. Release 1.57.0 (2026-07-10) began gating session tool calls on `evaluated_permission`. Release 1.59.0 (2026-07-22) added model effort, initial session events and threads delta streaming.